**Diagnosing a 400 by checking version, model and value**

Three details help trace a 400 error from the Claude API to a deprecated parameter: the API version, the model and the value sent. With version `2026-10-21`, the presence of the field is enough to fail the request. With an older version, two things must both be true: the value differs from the default, and the request targets Claude 4.7 or a later model, or Claude Mythos Preview. The fields that behave this way are `temperature`, `top_p` and `top_k`.